The MCP server behind a Claude Managed Agents workload authorization grant setup must meet three conditions. It implements MCP authorization as defined in the 2025-11-25 specification version, it communicates over the streamable HTTP transport, and it has a public `https` URL on the default port. Workload authorization grants are short-lived JWTs that identify an agent and its organization, and they are in beta, available by request.